**Export** is the button in the in-app configuration window of Claude Desktop on 3P (third-party inference) that turns the entered settings into a deployable file. After an administrator has filled in the Amazon Bedrock provider, credential and model settings on an evaluation device, clicking it produces a `.mobileconfig` file for macOS or a `.reg` file for Windows. The administrator then deploys that file with MDM (mobile device management).